**Briefing: installing hookify, its requirements and its listed future work**

*What it is.* Hookify is a plugin kept in Anthropic's claude-plugins-official repository on GitHub. It lets Claude Code users create hooks by writing markdown rule files, which define patterns to watch for and messages to show, instead of editing `hooks.json` files.

*How it is installed.* The plugin belongs to the Claude Code Marketplace. According to its README, it should be auto-discovered when the marketplace is installed. Anyone testing it manually can load it with a directory flag:

```bash
cc --plugin-dir /path/to/hookify
```

*What it needs.* The one requirement is Python 3.7+. Hookify uses only the Python standard library, so it has no external dependencies.

*When setup goes wrong.* The README gives two checks for import errors. One is to confirm that Python 3 is available by running `python3 --version`, and the other is to confirm that the hookify plugin is installed.

*Licence.* The plugin is released under the MIT License.

*What is listed for later.* Five items appear in the README under the heading "Future Enhancements", and they are listed as future work rather than as current features:

- Severity levels, distinguishing error, warning and info
- A library of rule templates
- An interactive pattern builder
- Utilities for testing hooks
- Support for JSON format in addition to markdown

As documented, rules are markdown files with YAML frontmatter, and a rule's `action` is either `warn` or `block`.